**`--rewind-files` on the bare Claude Code CLI**

`--rewind-files` takes a checkpoint UUID, the UUID of the user message that marks a restore point, and rewinds files non-interactively with `claude -p`. On the bare Claude Code CLI the command needs `CLAUDE_CODE_ENABLE_SDK_FILE_CHECKPOINTING=true`, because the CLI never sets that variable itself. Without it, the result is the error "File rewinding is not enabled". Set the variable on the command and resume the session that created the checkpoint:

```bash
CLAUDE_CODE_ENABLE_SDK_FILE_CHECKPOINTING=true claude -p --resume <session-id> --rewind-files <checkpoint-uuid>
```